**Everything runs on Google Cloud, so can one `AnthropicVertex` object handle my whole EFS integration?**

Plan on two Python clients. With Enterprise Frontier Safeguards (EFS, in beta) on Claude Models on Google Cloud (Google managed), profile management and message traffic are split:

```python
import anthropic
from anthropic import AnthropicVertex

profiles_client = anthropic.Anthropic()
messages_client = AnthropicVertex(project_id=project_id, region="us")
```

The first creates and retrieves your end customers' user profiles. The second sends their messages to Claude.

`AnthropicVertex` has three requirements. Install the SDK's Google Cloud support, pass your own project ID, and choose a region where you saved an EFS bucket, such as `us`.